**We're an Azure shop. Does that rule us out of customer-managed keys for Claude Enterprise?**

*Somebody told me Anthropic only accepts keys from AWS.*

That's mistaken. Azure Key Vault can hold your key for customer-managed encryption keys (CMEK), the feature where Anthropic encrypts certain data at rest with a key you create in your own cloud. Azure Key Vault works for both Claude Enterprise and Claude Platform. AWS KMS serves the same two products, so a team on either cloud can keep its key there.

Two other products are tied to a particular service: Claude Models on Google Cloud (Anthropic managed) uses Google Cloud KMS keys, and Claude Platform on AWS uses AWS KMS with its own setup page.